**`add_user_message` and `add_assistant_message` (Python helpers for the Anthropic API)**

`add_user_message` and `add_assistant_message` are two helper functions that a developer writes in Python to build a message history for Claude. Each takes the `messages` list and a piece of text. The first appends an entry with the `"user"` role, and the second appends one with the `"assistant"` role, which is used for Claude's replies.

```python
def add_user_message(messages, text):
    user_message = {"role": "user", "content": text}
    messages.append(user_message)

def add_assistant_message(messages, text):
    assistant_message = {"role": "assistant", "content": text}
    messages.append(assistant_message)
```